Getting a matplotlib y-axis to display short currency labels, such as `$1.5M`, takes one line once a formatting function exists. A lambda taking `x` and `p` hands `x` to `format_number(x, 'currency')`, a helper that adds `$` and a B, M or K suffix for large values. `mticker`, the alias for `matplotlib.ticker`, supplies the `FuncFormatter` wrapper. The usage comes from the data-visualization skill of the Data Analyst plugin in Anthropic's anthropics/knowledge-work-plugins repository.

```python
# Usage with axis formatter
ax.yaxis.set_major_formatter(mticker.FuncFormatter(lambda x, p: format_number(x, 'currency')))
```